**After a key rotation, I'd like to tell "bad key" apart from "key isn't allowed to do this." Which Claude API exceptions are those in Java, PHP and Ruby?**

Those are two statuses. A 401 signals an issue with the credential, such as a malformed, revoked or expired API key. A 403 means that the key lacks permission to use the specified resource.

For 401, Java throws `UnauthorizedException`, PHP throws `AuthenticationException`, and Ruby raises `AuthenticationError`. Java is the one whose name starts differently, so don't carry the PHP name over.

For 403, Java and PHP both use `PermissionDeniedException`, and Ruby uses `PermissionDeniedError`.

One caveat applies to 401: a message that begins `CORS requests are not allowed for this Organization` is about browser requests being blocked, and the credential is fine.